**A dropped definition with a job still in the history**

A pottery studio's scheduler lets Claude start kiln firings through a custom `start_firing` tool. The app replies right away that firing has begun and reports the outcome hours later. After a refactor, `start_firing` is missing from the tools that the app sends, and old conversations begin failing with a 400.

On the Claude Messages API, a request uses async tools when it has any one of three things: the wait tool, a running result (a `tool_result` with `status: "running"`), or a late result (one that follows an earlier result of the same call). The studio's histories contain the last two.

Both kinds are allowed only when the call's tool is a custom tool that the request defines. Restoring the `start_firing` definition satisfies that condition. Requests with such results also need the wait tool's entry in `tools`.